**The hint on the "Effort isn't available with thinking turned off" error**

This Claude Code error appears when extended thinking is off and the effort level is above `high`, and it ends with a hint after the `·` character. The hint's wording depends on the kind of session. A non-interactive session shows `use --effort high (or the effortLevel setting)`. A session that the Claude Desktop app runs shows `you can lower effort to High`.